**`<summary></summary>` tags in context compaction**

The `<summary></summary>` tags wrap the summary that the model writes during SDK-based context compaction, the Anthropic Python SDK feature provided by the `compaction_control` parameter. Compaction replaces the conversation history with that summary after token usage passes a threshold. The tags aren't parsed. Their only job is to help guide the model as it produces the summary. The Claude Cookbook recipe "Automatic context compaction", dated November 24, 2025 and written for Anthropic SDK 0.74.1 or later, states this directly.